Employers, organizations, positions and schools are record types that can be created from Claude alongside candidates and jobs, by way of `create_employer`, `create_organization`, `create_position` and `create_school`. A list of industries is available through `list_industries`. The plugin supplying these five tools is Manatal, the recruiting plugin found at claude.com/marketplace/plugins/manatal.